**My understanding is that I can limit an Ask Analytics search of Rystad's library to a particular time period. Is that right?**

That's correct. The Ask Analytics connector, which lets Claude search Rystad Energy's analytics library, finds relevant documents by query and supports date filters. The filters are optional, so a search can run with or without them. For the documents it finds, the connector returns their key content along with their metadata. One of the listing's sample questions has a time limit built in: "What has Rystad published on floating offshore wind costs this year?"